The "Remote managed settings failed to load" warning in Claude Code includes a cause in parentheses, and that cause names what failed when Claude Code tried to load the organization's server-managed settings. Example causes are `network error`, `request timed out` and `authentication rejected (401)`. The first step in fixing the warning is to act on whichever cause is named.